**The ~1.6x PR throughput figure and where it comes from**

About 1.6x is the lift in pull request (PR) throughput reported for high-AI-usage engineers at Mercari. The number appears in the description of the session that Yu Nakai gave at Code w/ Claude 2026. That description ties the increase to two things Mercari built in its shift from Human-in-the-Loop to Human-on-the-Loop, namely an Agent Harness and Agent-Spec Driven Development, known as ASDD.